**A `model` setting that Claude Code doesn't use**

If the `model` key in a Claude Code settings file appears to have no effect, look for `ANTHROPIC_MODEL` in the environment. The setting is consulted only when that variable is unset. The `autoConnectIde` key stands in the same relation to `CLAUDE_CODE_AUTO_CONNECT_IDE`. Don't extend this to every case: where a behavior has an environment variable as well as its own settings key, the one Claude Code reads first varies from key to key.